# Pre-Mortem: Three Assumptions That Break When a Claude Opus 4.6 Batch Job Moves to Opus 5.6

A pre-mortem lists what could go wrong before a change ships. The job here runs on the Message Batches API with Claude Opus 4.6. It reads a 700,000-word archive of meeting transcripts and writes a 200k-token digest. The plan is to switch it to `claude-opus-5-6`.

**Assumption 1: the archive still fits, because both models have a 1M-token context window.** The windows match in tokens but not in words. Models before Claude Opus 4.7 hold about 750k words in 1M tokens. The current tokenizer arrived with Opus 4.7 and fits roughly 555k words, or 2.5M Unicode characters, into the same count. A 700,000-word archive exceeds that estimate and has to be split.

**Assumption 2: the long digest is still available.** The job sends the `output-300k-2026-03-24` beta header, which allows up to 300k output tokens on the Message Batches API. The supported models are Opus 5.5, Opus 5, Opus 4.8, Opus 4.7, Opus 4.6, Sonnet 5.5, Sonnet 5, Sonnet 4.6 and Haiku 5.5. Opus 5.6 is absent from that list, as are Claude Fable 5.2 and Sonnet 5.6. The listed max output for all four latest models is 128K tokens, which is the synchronous Messages API limit.

**Assumption 3: the thinking settings carry over.** The job sets `thinking.type` to "enabled" and supplies `budget_tokens`, the manual mode called extended thinking. That mode is already deprecated on Opus 4.6 and Sonnet 4.6, and later models, Opus 5.6 among them, do not accept it.

**Action items:** divide the archive, plan the digest as several shorter outputs, and remove the manual thinking configuration.